**`gcloud kms keys add-iam-policy-binding` for CMEK**

`gcloud kms keys add-iam-policy-binding` grants Anthropic's service account access to a Google Cloud KMS key for customer-managed encryption keys (CMEK). The command runs twice against the same key and member. One run assigns the Cloud KMS CryptoKey Encrypter/Decrypter role and the other assigns Cloud KMS Viewer.

```bash
gcloud kms keys add-iam-policy-binding <your-key-name> \
  --project=<your-project-id> \
  --location=<region> \
  --keyring=<your-keyring-name> \
  --member="serviceAccount:anthropic-cmek-client-us@gcp-anthropic-cmek-clients.iam.gserviceaccount.com" \
  --role=roles/cloudkms.cryptoKeyEncrypterDecrypter

gcloud kms keys add-iam-policy-binding <your-key-name> \
  --project=<your-project-id> \
  --location=<region> \
  --keyring=<your-keyring-name> \
  --member="serviceAccount:anthropic-cmek-client-us@gcp-anthropic-cmek-clients.iam.gserviceaccount.com" \
  --role=roles/cloudkms.viewer
```